**Sizing a job that can run while you're in meetings**

Tomás leads a Go team and has workshops all afternoon. His to-do list says "reorganize the user code," and he won't be around to answer questions about it.

A Claude Code cloud session, which runs on cloud infrastructure against a GitHub repository, keeps working after he leaves the page. The task should be scoped with clear boundaries so that Claude doesn't need guidance mid-task. Tomás can name the file, the target structure, and the check:

```
Split the UserService class in /src/services/user.go into three focused services:
  - UserAuthService (login/logout/sessions)
  - UserProfileService (profile CRUD operations)
  - UserPreferencesService (settings/preferences)

Ensure all tests still pass.
```

With the structure defined up front, the refactor takes time but is unlikely to need his input. Claude automatically creates a pull request when it finishes, and Tomás reviews it after his workshops.